**Total beginner question. I've got Claude API credentials already. Is that enough to try Claude Managed Agents, or am I missing steps?**

You have the first of three requirements:

1. Credentials, either for the Claude API or for a cloud platform that offers Managed Agents.
2. A beta header on every request to a Managed Agents endpoint, because the product is in beta. The SDK and the `ant` CLI add it for you. Raw HTTP calls send `anthropic-beta: managed-agents-2026-04-01`, unless the feature you're calling has its own header instructions.
3. An organization without HIPAA readiness enabled, if you use cloud or self-hosted sandboxes. A sandbox is where the agent runs commands and works on files.

You don't have to apply to join the beta to use those sandboxes.